**Q: We have our own dev container already. I assume I have to copy over Anthropic's reference files before Claude Code will work in it?**

No. The Claude Code reference dev container configuration, kept in the `anthropics/claude-code` repository, is made up of three files: `devcontainer.json`, `Dockerfile`, and `init-firewall.sh`. When you add Claude Code to your own dev container through the Claude Code Dev Container Feature, none of the three is required.

They demonstrate one way to combine the pieces: the CLI, an egress firewall, persistent volumes, and a Zsh-based shell. The firewall script, for instance, is not needed by Claude Code itself, and you can rely on your own network controls in its place.